**Who to contact when a Claude Tag fix needs an admin**

A Claude Tag problem in Slack often can't be solved by the person who hit it, and the report has to reach someone else. The Slack administrator is frequently the wrong recipient. Troubleshooting steps that mention an admin refer to the manager of the organization's Claude account at claude.ai, the Claude admin. Users unsure who holds that role can find out from the person who originally set up Claude in the workspace.